**Q: How do I keep one MCP client from cancelling or reading another client's tasks?**

SEP-2663, the Model Context Protocol (MCP) Tasks Extension proposal created on 2026-04-27, says that all tasks should be bound to some authorization context, so that clients cannot cancel tasks or retrieve results they shouldn't have access to. How that binding works is left to each server, following its own existing permission model. The proposal also warns that in many cases the binding is not possible. The task ID then becomes the only line of defense, and it is unsafe for the server to support `tasks/list` at all. SEP-2663 is Final and not updated afterward, so check the current MCP specification for binding requirements.